An analyst named Mei keeps generating short-lived Google Cloud tokens and pasting them into Claude Code sessions so they can query BigQuery. Her administrator wants to end the pasting.

The self-hosted Agent Proxy can create those tokens itself. In an entry of its secrets file, the administrator sets `identity: gcp_access_token` or `identity: gcp_id_token` in place of the `material` field. The proxy then creates a token as its own Google Cloud identity and adds it to requests to the entry's hosts. For BigQuery, an access token entry fits:

```yaml
gcp-access:
  identity: gcp_access_token
  allowed_hosts: [bigquery.googleapis.com]
```

The secrets file may contain only one entry of each kind. The proxy needs a restart after the entry is added or changed. By default, sessions can make whatever calls the identity is permitted on those hosts, so its roles should be narrowed first.